# How to get a claude.ai connector working in a Slack DM with Claude

Use this procedure when a connector works on claude.ai but Claude Tag (Claude in Slack) says it has no access to that service in a direct message.

First confirm that you are in a one-to-one DM. A DM runs on your own claude.ai account and uses that account's connectors. A channel session is different: it uses the connections an admin attached to the channel, and Claude can use your personal connectors there for your own tasks only after you allow it.

Don't search Slack for a connector setting, because Slack has none. Setup and authentication both happen on claude.ai.

Work through these steps in order:

1. **Check the account link.** Send `@Claude` a direct message. If your Claude account isn't connected, Claude prompts you to connect it.
2. **Check the connector.** Open claude.ai/customize/connectors/yours. The connector should be listed there and shouldn't be asking you to connect it.
3. **Check the organization, for custom connectors.** On a Team or Enterprise plan, an Owner adds a custom connector to the organization before you can connect it.
4. **Start a fresh conversation.** Once you have connected or reconnected the connector on claude.ai, send Claude a new top-level direct message.

A session loads its connectors when it starts, so replying in a DM thread that already exists won't show the change. That thread keeps the connector set it started with.